Running under zero data retention (ZDR) does not rule out answers that point back to the document text behind them. On Claude Platform, that capability is called citations, and its ZDR status reads "Eligible (restrictions apply to Covered Models)". The parenthetical matters when choosing a model: before relying on ZDR for a `/v1/messages` request with citations enabled, check whether the chosen model is one of the Covered Models and which restrictions apply to it.